To mark content in the Model Context Protocol (MCP) as useful to both the user and the assistant, list both roles in one array: `["user", "assistant"]`. Multiple `Role` values are allowed because a single object can serve several audiences. In the 2026-07-28 schema this array belongs in the `Annotations` type, under the optional field `audience`.

```typescript
interface Annotations {
  audience?: Role[];  // for example ["user", "assistant"]
  priority?: number;
  lastModified?: string;
}
```